`/skill-creator` and `/skill-doctor` are the two skill-related Claude Code commands that the single agent loop kit (anthropics/single-agent-loop-kit) relies on. The kit turns subagents into skills that the main agent loads on demand. It uses `/skill-creator` for drafting and auditing skills, and that command is installed like this:

```
/plugin install skill-creator@claude-plugins-official
```

`/skill-doctor` has a different role: it shows what each skill costs and how often it is used.